**Maximum output tokens by Claude model**

`max_tokens` in the Claude API has a per-model maximum that covers thinking and text together. The maximum is 128K tokens for Claude Fable 5.2, 5.1 and 5, Claude Mythos 5.2, 5.1 and 5, Claude Mythos Preview, Claude Opus 5.6, 5.5, 5, 4.8, 4.7 and 4.6, Claude Sonnet 5.6, 5.5, 5 and 4.6, and Claude Haiku 5.5. Two models have half that figure: Claude Opus 4.5 and Claude Haiku 4.5 each top out at 64K output tokens.